**`server/discover` in MCP SEP-2575**

`server/discover` is the discovery RPC that SEP-2575, "Make MCP Stateless", introduced for the Model Context Protocol (MCP). Calling it returns the protocol versions a server supports, its capabilities and other metadata. Because every server advertises this information through the same standard method, a client can adapt to different server implementations. SEP-2575 is a Standards Track proposal created on 2025-06-18 that reached Final status. It is preserved as a historical record of the accepted design, so the current MCP specification and its changelog are the authoritative requirements.